An office manager at a veterinary clinic, Hannah, looks after the clinic's Claude subscription, which is on the Team plan. The vets want to brainstorm a new appointment schedule together on a board with Claude, and they ask whether she has to switch something on first.

They are describing Claude Whiteboards, the feature where a team brainstorms with Claude on one shared board. On Team plans it is on by default, according to Anthropic's changelog entry announcing general availability, so its default state at the clinic is enabled. The same entry described the feature as rolling out, with Team among the plans named.

On the board, Claude can map out a plan for the schedule or group the vets' notes by theme. Hannah can send them to the Help Center to get started.